A small agency is moving its builds from a self-hosted server to a popular hosting platform that many other companies also use. The lead developer edits the trusted provider's address in the agency's Anthropic organization, and the change is refused.

This is a condition of the Claude API's Update Federation Issuer endpoint, `POST /v1/organizations/federation_issuers/{federation_issuer_id}`. A federation issuer is a registered external OIDC identity provider, and its `issuer_url` is the `iss` claim value that tokens must match. Changing `issuer_url` to a well-known shared platform is rejected while any live rule under that issuer would not constrain tenant identity. A single such rule is enough to block the update. The developer needs to review the issuer's live workload identity federation rules, make sure none leaves tenant identity unconstrained, and then resend the update with an `org:admin` OAuth access token.